The competitive map template in the asset-comps skill (Anthropic's anthropics/life-sciences repository) opens with this title line:

```markdown
# [Asset Name] ([Company]): [Stage] [Mechanism] for [Indication]
```

Its headed parts follow in a fixed order: Bottom line, Main rivals against the asset, Standard of Care Context, category sections such as "First-Line Therapies" or "EGFR-mutant", Adjacent Mechanisms, Pipeline, Withdrawn/Failed, Competitive Dynamics, Gaps and Sources. Adjacent Mechanisms covers different targets competing for the same patients and takes the same shape as the category sections.